**`protocol_template` and `template_source`**

`protocol_template` and `template_source` are two fields of `waypoints/intervention_metadata.json` that Claude reads in Step 4 of the clinical-trial-protocol skill, in Anthropic's anthropics/healthcare repository. The first stores the path of the protocol template, which is either `assets/[name].md` or a path provided by the user. The second holds `"directory"` or `"user_provided"` and exists for logging and debugging only.